**What specific tasks did Solve Intelligence use to evaluate Claude?**

Anthropic's case study on Solve Intelligence names two tasks from the company's model evaluation. In one, Claude had to locate a single claim limitation buried in hundreds of pages of earlier patents. In the other, it had to build a response to a 103 rejection, which is the patent examiner's objection that an invention is obvious. Both were drawn from real patent work with known answers, so the graders could tell whether a candidate model had got them right, and getting them right was the condition for a model to earn a place in the product.